The WG Leads of the MCP Progressive Disclosure Working Group, the Model Context Protocol group that studies how tools, resources, prompts and tasks could be organized beyond flat lists, hold autonomous authority over two routine matters. They set meeting logistics and scheduling, and they choose the priority order of proposals within the working group. Neither decision needs a consensus of the group or approval from a Core Maintainer.